**Checking that an exported IndexedDB file is complete**

To confirm that an IndexedDB export is complete, a tester runs `SELECT sum(length(value)) FROM Records;` against the original file and against the exported copy. Two other checks are unavailable, since `SELECT count(*)` and `PRAGMA integrity_check` both stop with `no such collation sequence: IDBKEY`. That message does not indicate a damaged export. It stems from a custom collation in WebKit and shows up on the original file as well. This guidance comes from the `verify` skill in Anthropic's claude-for-msft-365-install plugin.